A C# shop generates product descriptions for a furniture catalog. Its developer has two old habits: adjusting randomness settings for livelier copy, and writing the opening words of the model's reply himself so that every description starts alike. Either habit can produce a 400 error once the Messages API requests target Claude Sonnet 5.6.

The randomness settings are the sampling parameters `temperature`, `top_p`, and `top_k`. Requests to Claude Sonnet 5.6 must omit all three. Writing the start of the reply is called prefill: the request's `messages` list ends with a partly written assistant turn. Claude Sonnet 5.6 requests must not end that way. In the C# SDK, as in the Go SDK, the field is spelled `Messages`.

He deletes the three parameters and removes the trailing assistant turn from `Messages` before calling `claude-sonnet-5-6`.